**Server model calls are treated like other Messages API calls**

When a self-hosted Claude Managed Agents server sends its model calls to the Claude API, retention follows what your organization has already agreed on and configured with Anthropic. The choice of model can still matter, since certain models carry a data retention requirement of their own on every platform that offers them. For organizations that hold one, the arrangement that extends to these calls in the same way as to other Messages API calls is legacy zero data retention, or Legacy ZDR.